Cecilia Ziniti, Co-founder and CEO of the in-house legal platform GC AI, described the limits of earlier legal AI in Anthropic's case study. "Before using stronger models, legal AI systems required more manual prompting and editing to reach a useful result," she said. Outputs often needed significant cleanup, and once the need to verify sources was added, she said "early AI models alone didn't save time or yield more excellent results for most lawyers."